**orchestrate-onboarding-data**

`orchestrate-onboarding-data` is the onboarding skill in the Wealthbox plugin for Claude, which offers advisor workflows for Wealthbox CRM. It builds a verified onboarding data set from two kinds of input: uploaded materials and connected systems. Where those sources conflict, the skill reconciles them. It then routes the resulting information and work to Wealthbox.